**Q: Quickest way in Python to downscale an image before a Claude API call?**

Use Pillow, the Python imaging library. Copy the image, then call `thumbnail` on the copy with a bounding size:

```python
from PIL import Image

photo = Image.open("assets/damage_photo.jpg")
thumb = photo.copy()
thumb.thumbnail((1280, 720))
```

This is the approach in the Claude Cookbook guide "Cost Optimization on the Claude API" (August 9, 2026). There, a 2048x1536 photo came out at 960x720 rather than 1280x720. Send `thumb` to the Claude API in place of `photo`. Images are tokenized by pixel area, so the smaller version costs fewer input tokens: 928 against 4,088 in that example.